`protocol_complete.md` is described in the Step 5 notes of the clinical-trial-protocol skill (anthropics/healthcare) as the final deliverable in markdown format. The notes call the protocol "production-ready markdown suitable for version control." The same step's completion summary labels the protocol a draft for planning and discussion purposes only, and it lists reviews required before study initiation, including biostatistician review, clinical expert review, FDA feedback and IRB approval.